# Requirements for Starting a Claude Team Plan

The Claude Team plan is built for groups. It requires a minimum of two members and is not intended for individual use. Its sign-up rules treat the person who creates the account differently from the people who are invited afterward.

**The creator's address.** The account creator must sign up with a business email address. Public domains such as @gmail.com, @yahoo.com and @hotmail.com aren't allowed for this person. The restriction is specific to the creator: those same public domains can be added as permitted domains for other members of the organization.

**Members' addresses.** An organization on the Team plan has a set of allowed email domains. Every team member needs an address on one of those domains in order to be invited. The two email rules work together. A colleague whose only address ends in @gmail.com can't create the Team account, but that colleague can be invited once @gmail.com has been added as a permitted domain.

**Billing.** The Team plan offers monthly and annual billing, and the creator picks one of the two during sign-up.

**Where creation starts.** A new Team organization begins at claude.ai/login. The creator enters a work email address there, follows the onboarding prompts, and selects the Team plan.

| Topic | Team plan rule |
|---|---|
| Creator's email | Business address only |
| Invited member's email | Must be on one of the organization's allowed domains |
| Team size | Two members or more |
| Billing options | Monthly or annual |